**Q: I need my initials on all twelve pages of a document. With Anthropic's PDF Viewer plugin, that can be done in one batch rather than twelve separate calls, can't it?**

Yes, it can. For initials on every page, the `/pdf-viewer:sign` command in the anthropics/knowledge-work-plugins repository tells Claude to batch one `image` annotation per page in a single `add_annotations` call. `add_annotations` is the action of the `interact` tool that places annotations on the PDF, and it takes a list of them. For your twelve-page document, that list would hold twelve `image` annotations, one for each page. The initials are placed as images and are not a certified or cryptographic digital signature.